Before raw video can be captured from a Zoom meeting on Windows, the app needs the user ID of the person whose video it wants. The partner-built Zoom plugin in Anthropic's knowledge-work-plugins repository gets it from a list of participant IDs of type `IList<unsigned int>*`, whose size comes from `GetCount()` and whose entries come from `GetItem(index)`. A null list, an empty list or a null controller stops its example. `GetParticipantsList()` supplies the list, on the `IMeetingParticipantsController*` that `meetingService->GetMeetingParticipantsController()` returns.

```cpp
IList<unsigned int>* participantList = participantsCtrl->GetParticipantsList();

if (!participantList || participantList->GetCount() == 0) {
    std::cerr << "[VIDEO] No participants in meeting" << std::endl;
    return;
}
```